**Keeping the weekly plan in the tools you use daily**

A file is convenient for reference, but some people want their weekly plan inside Notion or waiting as a Slack message to themselves. For that, the user turns on the connector for the tool in question and tells Claude to send its output there instead of creating a file. Those who do want a file have a choice as well, since Claude can produce the plan as a spreadsheet rather than a Word document.